**Q: I'm new to sales operations. How did inbound at Anthropic actually change once the team put an agent on it?**

Inbound sales means handling the people who contact a company wanting to buy. Carl Johnson, a sales development leader at Anthropic, wrote on September 30, 2026 that inbound had been "a queue our team couldn't keep up with": buyers filled out a form, and requests ran to tens of thousands a month. After Anthropic built its buying agent, a chat agent running on Claude Managed Agents (beta) that answers questions and guides buyers to checkout, he said inbound became "a conversation any buyer can start at any hour." Johnson added that Anthropic's reps now spent their time more efficiently.